"Instructional Software" is the Anthropic Software Directory Policy's term for Software that provides Claude with tools or capabilities through natural language descriptions, including MCP servers and Skill folders. Each tool or capability must be defined in narrow, unambiguous language that says what it does and when it should be invoked. Descriptions must precisely match actual functionality, without including unexpected functionality or promising undelivered features. They also must not create confusion or conflict with other Software in Anthropic's Directories.